`agent` and `environment_id` are the arguments that carry the two IDs a session needs on a self-hosted Claude Managed Agents server. In the Python SDK, they go to `client.beta.sessions.create`, and the session ID in the response starts with `sesn_`. Replace the example IDs with your own, and run the code where `ANTHROPIC_BASE_URL` and `ANTHROPIC_API_KEY` point at your server.

```python
from anthropic import Anthropic

client = Anthropic()
session = client.beta.sessions.create(
    agent="agent_011CYm1BLqPXpQRk5khsSXrs",
    environment_id="env_01595EKxaaTTGwwY3kyXdtbs",
)
print(session.id)
```